**We have two Anthropic organizations. Can I try my EFS bucket in one of them and hand it over to the other later?**

Plan on that not being possible. With customer-owned storage in Enterprise Frontier Safeguards (EFS, in beta), a bucket becomes tied to an Anthropic organization, and you should treat the tie as permanent.

In the Claude Console, the tie forms when you select the bucket for a workspace. In the Admin API, it forms with the first attach request that succeeds, and it covers the bucket, its name, its KMS key, and its IAM roles.

Before either action, confirm the organization. In the Console, check that you're in the one whose workspaces will use the bucket. With the API, check that your key or token belongs to it.